# Design Note: A Travel Server for MCP

**Scope.** The project is a Model Context Protocol (MCP) server, meaning a program that exposes particular capabilities to AI applications over standardized protocol interfaces. It belongs to the same family as calendar servers (scheduling), Slack servers (team communication), GitHub servers (code management), database servers (data queries) and file system servers (document access). This one searches flights.

**Entry point for the user.** The server offers a prompt named "Plan a vacation". In MCP, a prompt is a ready-made template of instructions that tells the model which tools and resources to work with, and the user controls it. "Draft an email" and "Summarize my meetings" are prompts of the same kind.

**Discovery and execution.** Tools are functions that the model calls and the server runs, and they involve two protocol operations. `tools/list` returns an array of tool definitions with their schemas, and `tools/call` runs one tool and returns its execution result.

**Tool definition.** The flight tool is described with five fields: `name`, `title`, `description`, `inputSchema` and `outputSchema`. `tools/list` returns it in this form:

```json
{
  "name": "searchFlights",
  "title": "Search Flights",
  "description": "Search for available flights",
  "inputSchema": {
    "type": "object",
    "properties": {
      "origin": { "type": "string", "description": "Departure city" },
      "destination": { "type": "string", "description": "Arrival city" },
      "date": { "type": "string", "format": "date", "description": "Travel date" }
    },
    "required": ["origin", "destination", "date"]
  },
  "outputSchema": {
    "type": "object",
    "properties": {
      "flights": {
        "type": "array",
        "items": {
          "type": "object",
          "properties": {
            "flightNumber": { "type": "string" },
            "priceUsd": { "type": "number" }
          },
          "required": ["flightNumber", "priceUsd"]
        }
      }
    },
    "required": ["flights"]
  }
}
```

All three inputs are required strings, and `date` carries the `date` format. The output is an object whose `flights` array lists a flight number and a numeric price for each option.